**One compaction, one update**

Twelve requests with a single client-side compaction among them call for one revision of the spent-token figure, made at the moment the history is replaced. The other requests only append to the conversation and leave the figure as it was. A further revision waits for the next compaction. The value derived from that figure is `remaining`, the carry-over field in `task_budget`, which gives Claude an advisory token allowance for an agentic loop. Task budgets are a Claude API beta that uses the `task-budgets-2026-03-13` header.